Saving scripts that were paused for a large amount of unread output depends on timing in Claude Managed Agents (beta) with async tools. The developer has to raise or remove the budget while none of that thread's open calls has a result yet, which includes holding off on answering a call that waits on them. Otherwise the server ends those scripts when no call on the thread runs or waits. A script that calls again after its first new call returned an error is also ended, once results are in for its open calls. Both behaviors apply when a session budget reaches its cap.